**Surely `client.files.upload(file: "invoices/march.pdf")` opens that path for me, like most upload helpers do?**

No. In the Anthropic Ruby SDK, a plain `String` handed to `client.files.upload` is treated as the contents of the file. Your call would send the characters `invoices/march.pdf` to the Claude Files API, and the PDF sitting at that location would never be opened or transmitted.

To send the file on disk, turn the path into a `Pathname` and wrap it in `Anthropic::FilePart`, the SDK's wrapper for upload data:

```ruby
require "pathname"

file = client.files.upload(
  file: Anthropic::FilePart.new(Pathname("invoices/march.pdf"), content_type: "application/pdf")
)
```

This uses `client.files` with no beta header, which requires version 1.64.0 or later of the Ruby SDK.